A tech lead whose team writes code with an AI assistant wants security checked both during writing and at merge time, but he does not want a bot holding up the team's approvals. Anthropic's cybersecurity page describes this as security review across the development loop, offered through Security guidance in Claude Code and Code Review in Claude Code.

Anthropic describes two stages. While writing, Claude checks its own edits and fixes issues in the same session. Afterward, specialized agents re-examine pull requests, the proposed changes awaiting merge, against the team's codebase. The agents post verified findings inline. On the lead's main concern, Anthropic says these findings are posted without blocking the team's review gates. Anthropic's stated aim is to review code for security at every stage of development.